**Q: Can an MCP root be an https URL? And can I give a server both my frontend and backend repos?**

An https URL won't do, but several repositories will. In the Model Context Protocol (MCP) `2026-07-28` specification, a root (a filesystem location the client exposes to a server) has a `uri` that uniquely identifies it and MUST be a `file://` URI. It may also have a `name`, an optional human-readable label for display. Two repositories become two roots:

```json
[
  {
    "uri": "file:///home/user/repos/frontend",
    "name": "Frontend Repository"
  },
  {
    "uri": "file:///home/user/repos/backend",
    "name": "Backend Repository"
  }
]
```

Roots is deprecated as of `2026-07-28`, so new implementations SHOULD NOT adopt it.